A student building a Model Context Protocol (MCP) server for searching lecture notes adds a few print statements to see what happens. The server runs locally over the stdio transport. After the change, the host application no longer works properly with it.

His debugging lines went to stdout, the standard output stream. A local MCP server should not log messages to stdout, because doing so interferes with protocol operation. The place for logs is stderr, the standard error stream. For a server on the local stdio transport, the host application automatically captures everything written to stderr, so no additional setup is needed. The fix is to redirect each print statement so that it writes to stderr and to leave stdout to the protocol.